Problems found on vendor bills do not all belong to the same person. A charge for undelivered goods, a missing invoice or a quantity short needs an answer from the vendor. A prior-period correction, or anything already closed, goes to the bookkeeper. Whether to short-pay, whether to accept a price increase and how to settle a coding question are the owner's decisions. Sorting exceptions this way before showing them is the escalation step in ap-processor, a skill in Anthropic's small-business plugin.